**Briefing: holding a stakeholder review**

This briefing summarizes what the stakeholder-update skill in Anthropic's product-management plugin says about the stakeholder review or demo, a meeting held to show progress, gather feedback and build alignment.

**Agenda.** The format has five steps. Context reminds stakeholders of the goal and what they saw last time. The demo shows what was built. Metrics covers any early data or feedback. Feedback is structured time for questions and input. Next steps states what is coming and when the next review will be.

**What to show.** The skill advises using the real product whenever possible, on the ground that "Slides are not demos."

**How to collect input.** The skill prefers "What feedback do you have on X?" to "Any thoughts?" It recommends setting expectations about which feedback is actionable at this stage, capturing what people say visibly, and committing either to address it or to explain why not.

**Reporting status and asking for help.** Two of the skill's general tips for stakeholder updates also concern being specific and honest. Status colors, which run Green (on track), Yellow (at risk) and Red (off track), should reflect reality and not optimism. Yellow is not a failure; the skill describes it as good risk communication. Requests need to be specific and actionable, so "We need a decision on X by Friday" counts as an ask and "We need help" does not.